**Troubleshooting: Poll for Work on the Claude API**

These entries cover the beta endpoint `GET /v1/environments/{environment_id}/work/poll`, which an environment worker uses to get work items from the queue of a self-hosted sandbox environment.

**The poll returns at once instead of waiting.** Check whether the request includes `block_ms`. This optional query parameter says how long to wait for work to arrive before returning. When it is left out, the poll is non-blocking and returns immediately if no work is available.

**I want the poll to wait a full second or longer.** One request cannot do that through `block_ms`. The value is in milliseconds and must be between 1 and 999, so 1000 is out of range, and so is 0.

**An unacknowledged work item was reclaimed even though I set nothing.** The optional `reclaim_older_than_ms` query parameter has a default of 5000 ms that applies when it is omitted. Unacknowledged work items older than the threshold are reclaimed. To use a different age, pass another number of milliseconds, with 1 as the minimum.

**I am unsure what identifies my worker for Console metrics.** The optional `Anthropic-Worker-ID` header does this. It holds a unique identifier for the specific worker that is polling, and it is used to track aggregated environment-level work metrics in Console.

**I cannot find where my application is supposed to call this endpoint.** It does not have to. The pre-built environment worker that comes with the SDKs and CLI calls the environment work endpoints automatically to orchestrate sessions with self-hosted sandbox environments. Their documentation exists as a reference.